A computational biologist at a small biotech now has a folder full of downloaded read files from a public study. His analysis pipeline needs a table describing those samples, and he would rather not type it out.

In the nextflow-development skill of Anthropic's bio-research plugin, the `samplesheet` command of `sra_geo_fetch.py` creates that table, a samplesheet compatible with nf-core pipelines:

```bash
python scripts/sra_geo_fetch.py samplesheet <GEO_ID> \
    --fastq-dir <FASTQ_DIR> \
    -o samplesheet.csv
```

It takes three options. `-f, --fastq-dir` points to the directory holding the downloaded FASTQ files and is required. `-o, --output` sets the samplesheet's path and defaults to samplesheet.csv. `-p, --pipeline` names the target pipeline, and when he leaves it out the pipeline is auto-detected. For study GSE110004 with reads in `./fastq`, he supplies that ID and `--fastq-dir ./fastq`.